You restart Claude Code, resume the session, and Claude can no longer reach a subagent by name. For a subagent that wasn't launched as an agent team teammate, the fix is to hand Claude the agent ID. A single message sent by ID brings the name back into use, except when a newer agent now holds it. To match the name to its ID, search `~/.claude/projects/{project}/{sessionId}/subagents/` for the name inside the `agent-{agentId}.meta.json` files.